**`user.message` at the budget cap**

`user.message` is a work-starting event in Claude Managed Agents (beta). If you send it, or any other event that begins new work, while the session is at or over its session budget, the request is rejected with a 400 error. The error names the settle events, those that settle work already in progress, which the session still accepts: `user.tool_confirmation`, `user.tool_result`, `user.custom_tool_result` and `user.interrupt`.